Users of Wen's internal chat tool type slash commands straight into the message box, and her app forwards them to the agent unchanged. When someone asks how much conversation space is left, she wants structured numbers for a chart, and she was about to scrape them from the reply text.

No scraping is needed with the TypeScript Agent SDK. When an application sends `/context` as a prompt instead of calling the `getContextUsage()` method, Claude Code attaches an `SDKContextUsage` payload to the `context_usage` field of the assistant message that delivers the result. The field requires Agent SDK v0.3.232 or later.

```typescript
import { query } from "@anthropic-ai/claude-agent-sdk";

for await (const message of query({ prompt: "/context" })) {
  if ("context_usage" in message) {
    console.log(message.context_usage);
  }
}
```